While reviewing a pull request for a ticket resale site, a senior front-end engineer notices that the code attaches chat listeners and opens the chat window in the very next lines after the script tag. She wants to know whether that order is right. For Zoom Virtual Agent, the virtual-agent skill of the Zoom plugin (a partner-built Claude plugin in anthropics/knowledge-work-plugins) prescribes a wait in between.

After the Zoom Campaign SDK snippet is embedded and configured, the host app, which is the site itself, waits for the SDK to be ready. Only then does it register event callbacks, the functions that run when the SDK reports an event. Starting or showing the engagement with `open` or `show` is the following step. Her review comment can state the order plainly: wait for readiness, register the callbacks, then use `open` or `show`.